No clear "you're in" signal has reached the admin of a library-cataloging service since she finished the portal steps, and she wants proof before booking time with the cloud team.

The signal is a button. In the Claude Console, she selects the organization that carries her customers' traffic and opens the Programs page at platform.claude.com/settings/programs. A **Configure** button on **Enterprise Frontier Safeguards** means that the organization has access to Enterprise Frontier Safeguards (EFS). If the button is missing, she reloads the page after a few minutes.

One more check applies before she continues. If this organization has, or once had, EFS only for the company's own use, the Anthropic account team must confirm that the company can offer EFS to its customers. A company without an account team contacts the Anthropic sales team at claude.com/contact-sales.